If an agent has to take new messages while a tool runs for minutes, and no Claude Mythos model is on offer for that, eleven others are. Three are Claude Fable models (5.2, 5.1, 5), four are Claude Opus (5.6, 5.5, 5, 4.8), three are Claude Sonnet (5.6, 5.5, 5), and the last is Claude Haiku 5.5. This is the selection for async tools in Claude Managed Agents, in beta, on Claude Platform on AWS.